Priya, a grant writer, has spent a year teaching another AI assistant her funders' names, her house style and her deadlines. She wants to try Claude but dreads explaining all of it again, and she also wants a way out if she changes her mind later.

Claude's memory transfer covers both directions. Memory is the stored context an assistant keeps about a user, and it can move between Claude and other AI providers. Priya can import the memories from her current provider into Claude through Claude's built-in import flow. Later she can export her Claude memory to keep as a backup or to migrate to another service.

Imports are available on Free, Pro, Max, Ultra, Team, and Enterprise plans on the web and Claude Desktop, except for Enterprise organizations on the legacy memory experience. They are experimental, so Claude may not always incorporate what she brings in.